Diego is building an internal dashboard for a retail chain and needs every key config in the company's Anthropic organization. He got the first batch and has been trying `page=2` and `page=3` in the URL, as he would on a blog.

The Claude API's List External Keys endpoint, `GET /v1/organizations/external_keys`, pages with a cursor instead of page numbers. Each response contains `next_page`, an opaque value, meaning one that Diego copies unchanged and does not build himself. He sends it as the optional `page` query parameter on the following request:

```bash
curl "https://api.anthropic.com/v1/organizations/external_keys?page=$NEXT_PAGE" \
    -H 'anthropic-version: 2026-10-21' \
    -H "Authorization: Bearer $ANTHROPIC_API_KEY"
```

Here `$NEXT_PAGE` holds the previous response's `next_page`. His first request omits `page`. His loop ends when `next_page` comes back null, which means no more results exist.